**Q: Where does the self-hosted Agent Proxy get the credentials it attaches to a session's requests?**

Claude Code's self-hosted Agent Proxy can add a credential from three sources:

- **Its secrets file**, a YAML file on the proxy's machine. Each entry names where the proxy reads the secret and which hosts the secret may go to.
- **Its own cloud identity**. On AWS or Google Cloud, the proxy can sign requests or get tokens as the machine or pod it runs on.
- **Your organization's settings**, meaning credentials saved in a bundle in Organization settings > Claude Tag. Anthropic stores these.

The sources differ in where the secret is kept and in what the proxy gets from it, so review both when choosing one.